Back-to-back appointments leave Tomasz, a financial planner, with a short gap between clients. By evening he has trouble recalling what he promised the first couple and which remarks were worth coming back to.

The follow-up workflow in Claude for Financial Advisors, a plugin from Anthropic, is meant to get this logged before the next meeting. Claude turns the client meeting into three things: a note for the CRM (customer relationship management) system, the follow-ups Tomasz committed to, and the opportunities it heard. Tomasz approves once, and Claude then writes what he approved to his CRM. The approval comes first: Anthropic says CRM updates are drafted and held until the advisor approves them.